`ask` is the `evaluated_permission` value that marks a tool call for your client to answer in Claude Managed Agents (beta). Send the answer when that call's own event arrives on the primary stream, the session-level event stream. Working this way prevents the 400 error that a `user.tool_confirmation` can return when it is sent from a subagent's `session.thread_status_idle` event before the listed call's event has arrived. The field is `evaluatedPermission` in Java and PHP and `EvaluatedPermission` in C# and Go.